Keeping costs low and proving that tools really run are two aims behind the guidelines for adding end-to-end tests to the Claude Agent SDK for Python. The e2e-tests README in anthropics/claude-agent-sdk-python asks for simple prompts and for checks of actual tool execution rather than only mocked responses. Contributors are also asked to record special setup requirements in the README itself. In the test code, availability of an API key is ensured through the `api_key` fixture, and the test is marked with the `@pytest.mark.e2e` decorator.